Lucía, a team lead, assumes that everything she types while Claude Code is busy waits in line, so she holds off on changing any session setting until the turn is over.

Claude Code queues most commands during a turn, but it runs some as soon as they are sent. Three of these change a setting: `/model` changes the model, `/effort` changes the effort level, and `/fast` changes fast mode. They differ in when the new setting applies:

* `/model`: from the next request in the running turn, after any cache warning is confirmed.
* `/effort`: from the next message sent. Queueing a message while Claude runs tool calls starts the level in the current turn.
* `/fast`: by the next turn, possibly sooner when turning fast mode off. A model switch caused by turning it on applies from the running turn's next request.